**We're deciding whether to adopt Anthropic's Rust library for a long-lived service. How stable is its interface between releases?**

Plan for some change. The Anthropic Rust SDK is in beta, and minor releases before version 1.0 can include breaking changes, so code that works with one minor release may need edits for the next. Its version numbers follow SemVer (semantic versioning) as Cargo defines it, which is described at https://doc.rust-lang.org/cargo/reference/semver.html.

In practice, treat a minor upgrade of the `anthropic` crate below 1.0 as work to schedule: build and run your tests against the new release before you ship it. Not every minor release has to break something, but any of them can while the SDK is in beta.